**How should Claude work in channels with guests** is a Claude Tag setting that is set per scope, such as a Slack channel, and who may change it depends on the value. On the Enterprise plan, a Claude Tag admin (a member whose custom role includes the **Claude Tag Admin** permission) can choose **Restrict** or **Channel only**. Choosing **Full access**, or setting a scope back to **Inherit**, stays with Owners.